Plugin Management, a plugin in the Claude marketplace, includes two skills. One is `cowork-plugin-customizer`, which customizes a Claude Code plugin for a specific organization's tools and workflows. The other is `create-cowork-plugin`, which guides users through creating a new plugin from scratch in a cowork session.